The bookkeeper at a design studio records expenses, purchase orders and client retainers in Hive. His colleagues want to connect Claude to the workspace for project tracking, and he asks whether the connection has anything for money matters or stops at tasks.

The Hive plugin for Claude does list finance-related tools on its marketplace page. Three carry "Finance" in their names: `activateFinanceRetainerAgreement`, `activateFinanceSourceConnection` and `addFinanceRecordNote`. Four are named for adding a line: `addExpenseLine`, `addJournalLine`, `addPurchaseOrderLine` and `addWorksheetLine`. One more, `adjustWorksheetLine`, is named for adjusting a worksheet line.

These names cover the retainers, expenses and purchase orders that the bookkeeper handles. The plugin connects Claude to a Hive workspace, and its listing states that it respects existing workspace permissions and authenticates through the user's Hive account. It is available at claude.com/marketplace/plugins/hive.